**`workflow_run.status_idle`**

`workflow_run.status_idle` reports that a workflow run has paused. It is an event of Claude Managed Agents (beta), where a workflow run is one execution of a program that an agent writes to run many agents. Reaching the session's budget is one example of a cause, but the event does not say why the run paused. A pause that follows an interrupt might not send this event at all.